A contributor who wants to explain how to use the Anthropic SDK for Rust has two places to consider, and a guide inside the repository is not one of them. General usage is covered on the SDK's page of the docs site, while a point a caller needs about one item takes a line or two in the docs of that item. Code blocks in those docs must all compile, with their wrappers hidden from view. These rules come from CLAUDE.md in anthropics/anthropic-sdk-rust.